**Batching a follow-up question with its conversation history**

A follow-up like "How is DNA copied?" can be batched together with the turns that came before it. In the Claude Cookbook example published October 8, 2024, a single Message Batches API request contains the opening user question, the assistant's answer and then the new user question. Roles mark who said what: `user` for the questions and `assistant` for the reply. With the Python SDK's `client.beta` methods, these turns are listed in `messages`, inside the request's `params`.

```python
import anthropic

client = anthropic.Anthropic()
messages = [
    {"role": "user", "content": "What is DNA?"},
    {"role": "assistant", "content": "DNA is like a blueprint for living things..."},
    {"role": "user", "content": "How is DNA copied?"},
]
response = client.beta.messages.batches.create(
    requests=[
        {
            "custom_id": "multi-turn",
            "params": {"model": "claude-sonnet-5-5", "max_tokens": 1024, "messages": messages},
        }
    ]
)
```